An architect's assistant app shrinks huge schematics for claude-fable-5 and, when the model wants a closer look, enlarges part of that shrunken copy. The close-ups are bigger but just as blurry.

The Claude Cookbook zoom tool crops from a better place. For each call it does the following:

1. It maps Claude's requested pixel coordinates onto the full-resolution original, which may be larger than the copy Claude saw.
2. It crops the region from that original.
3. It scales the crop up to the largest size the image budget allows (2576 pixels per side and 4784 visual tokens for claude-fable-5, one token per 28×28-pixel patch) and returns it.

If the original is twice as wide as the uploaded copy, x = 600 maps to x = 1200. Cropping from the original lets the zoom use every pixel the source image has, so the app must keep both versions.